The Agents, Sessions and Vaults endpoints of Claude Managed Agents (beta) have two request rate limits, both scoped to the organization. Create operations are capped at 300 requests per minute (RPM). All other operations on these resources are capped at 600 RPM. In the Python SDK, `client.beta.sessions.create` falls under the 300 limit, while `client.beta.sessions.retrieve` and `client.beta.sessions.list` fall under the 600 limit.